**Which `mcp-proxy` results are worth chasing when testing a Claude Enterprise MCP tunnel, and which can I ignore?**

You can ignore a `401` in the `status` field of a `request completed` line when it was logged before the user signed in to the connector. That response is normal at that stage. Two outcomes do call for troubleshooting. The first is no line at all for the test call in the log of `mcp-proxy`, the tunnel stack's proxy. The second is a line for the call with some other status. In both cases, you need to find where the request failed. The passing result is `200` or `202` at the time of the request, on the line whose `request_host` is the connector's hostname.